**Q: When I set up a Claude Code routine that runs in the cloud, can I choose how hard the model works, or only which model? Also, is the setup script still a plain text box?**

You can pick both. Claude Code 2.1.312, dated October 27, 2026, added an effort level to the model picker that appears when you create a cloud routine or edit an existing one. The addition was for routines that run in the cloud.

The setup script box improved in that same release. In cloud environment settings, it gained a Bash editor that colors the script, numbers its lines and offers a Copy button. Both additions were listed for Claude Code's cloud sessions.